**Q: How does `k12-lesson-plan-creation` handle four subjects with one skill? And what if my request mixes subjects?**

It routes to a separate reference file for each subject. In Step 0, Anthropic's `k12-lesson-plan-creation` skill tells Claude to work out the lesson's subject from the prompt and any prior conversation, then read the matching file:

- math: `references/math.md`
- ELA (English language arts): `references/ela.md`
- science: `references/science.md`
- social studies: `references/social_studies.md`

Step 0 itself is silent. If the subject is genuinely ambiguous, or the prompt spans multiple subjects, the skill tells Claude to ask the teacher about it in Step 1, the clarifying step.